**When the EFS guarantees take effect**

Enterprise Frontier Safeguards (EFS) from Anthropic carries three guarantees: zero data retention, no operator human review, and no training on customer data. All three apply only once EFS is live with the customer's own storage bucket. On the Claude Platform, a new bucket usually takes effect within 10 minutes, but it can take longer. Until it does, data might go to Anthropic-managed storage.